**We use SSO with Claude, and I'd like to know when seat tier assignment gets turned on or off. Is that logged anywhere?**

Yes. The Claude Compliance API records it as `org_sso_seat_tier_assignment_toggled`, meaning the organization's SSO seat tier assignment was toggled. The boolean `enabled` tells you whether SSO seat tier assignment is enabled after the change. `previous_enabled` tells you whether it was enabled beforehand, and that field is optional and may be null. Edits to the group-to-tier mappings are a separate activity type, `org_sso_seat_tier_mappings_updated`. To list just the on/off events, call:

```
GET /v1/compliance/activities?activity_types[]=org_sso_seat_tier_assignment_toggled
```